**Lab exercise: permanent versus one-turn system instructions in Python**

This exercise uses the Anthropic Python SDK and Claude Opus 5.6 to compare the two settings of `clear_at`, a field on `role: "system"` messages in the Claude Messages API.

**Step 1. Send the request.** Turn-scoped system messages are in beta, so call `client.beta.messages.create` and pass the beta header name in `betas`. The system message goes after the user turn.

```python
client = anthropic.Anthropic()

response = client.beta.messages.create(
    model="claude-opus-5-6",
    max_tokens=4096,
    messages=[
        {
            "role": "user",
            "content": "Draft a short status update on the database migration for the team channel.",
        },
        {
            "role": "system",
            "clear_at": "next_user_message",
            "content": "The reader is on call: keep this reply under 50 words.",
        },
    ],
    betas=["mid-conversation-system-clear-at-2026-08-21"],
)

for block in response.content:
    if block.type == "text":
        print(block.text)
```

**Step 2. Predict the follow-up.** Suppose a second request resends these two messages unchanged, then adds the assistant's reply and a new user message asking for a full write-up. Does the model receive the 50-word limit again? It does not. The value `"next_user_message"` made the instruction turn-scoped, and a user message now follows it.

**Step 3. Compare with the default.** Start a new conversation with `clear_at` set to `"never"`, or with the field left out, since `"never"` is the default. The model now receives the word limit at that position on every request that includes the message, the follow-up among them. These two strings are the only values that the field takes.

**Step 4. Check portability.** The `mid-conversation-system-clear-at-2026-08-21` header is required wherever you use the feature. It is offered on the same models and platforms as other mid-conversation system messages, which on Amazon Bedrock's bedrock-runtime means InvokeModel only, not Converse.